WisdomAI, a plugin in the Claude marketplace for questions about governed enterprise data, is described in its listing as learning from six kinds of material: documents, query logs, catalogs, semantic layers, dbt and BI metadata. The listing says that business context strengthens continuously as WisdomAI learns from these inputs, so it presents the learning as ongoing.